**I started Claude Code in the wrong folder. Must I restart?**

*New user here. I launched Claude Code from the wrong directory and spent twenty minutes explaining my project before I noticed. Can I switch folders and keep the chat?*

Yes. The `/cd <path>` command moves your Claude Code session to a new working directory, and the conversation comes with it:

```
/cd ../my-project
```

You don't have to remember the full path. Type part of it and Claude Code shows matching directory suggestions; press `Tab` to accept one. A related but different command is `/add-dir <path>`, which adds a working directory for file access, whereas `/cd` moves the session itself.